Halfway through drafting a grant application, a community theater's writing assistant won't take another message. It answered minutes earlier, no code was deployed, and starting a fresh conversation fails as well.

The assistant is an agent in Claude Managed Agents whose `model` is `{"id": "claude-opus-5-6", "inference_geo": "global"}`. The `inference_geo` value pins the geography serving its model requests. Someone has since removed `"global"` from the workspace's allowlist, `allowed_inference_geos`.

Managed Agents rechecks the pin on every turn, so a session that is already running refuses further turns once its pin is no longer allowed. New sessions can't be created from that agent either, which explains the second failure. A session's pin can't change mid-session. The developer can have the value allowed again, or update the agent to an allowed value and create new sessions from it.